**Questions and answers: how agencies and families responded to Binti's AI tools**

Binti makes software for child welfare agencies, and its AI features are powered by Claude, Anthropic's AI model. These answers follow Anthropic's case study on the company.

**What conditions were social workers facing?**
The case study says that they often spend half or more of their time on administrative tasks, amid a nationwide shortage of social workers. Frustration with paper forms, sticky notes, 70-column Excel spreadsheets and 20-year-old legacy government systems worsens turnover.

**Why did agency leaders adopt the tools?**
Felicia Curcuru, Binti's co-founder and CEO, tied adoption to retention: "Leadership teams are focused on reducing burnout and retaining skilled social workers. When they see how much time this saves and hear how much their staff appreciates it, adoption happens quickly."

**What did supervisors say about quality?**
They noted that "AI-assisted reports are consistently more thorough and accurate than what we typically see."

**How did families react?**
By Curcuru's account, families are often very open to AI handling paperwork. They want the social worker's full attention rather than watching notes being taken, and they welcome technology that helps reduce delays in a long process.

**What about families who do not speak English?**
A feature called Binti Translate lets families fill in forms in their preferred language and automatically translates their responses for caseworkers. The case study says that this lowers interpretation costs and lets non-English-speaking families fully participate.